**IM Groups tag, Zoom Team Chat API**

IM Groups is the tag (operation group) of eight Zoom Team Chat API operations that manage IM directory groups and their members. They list, create, retrieve, update and delete groups, and they list, add and delete members. The Zoom plugin in anthropics/knowledge-work-plugins gives these paths and operation IDs in `team-chat.md`:

```
GET    /im/groups                               imGroups
POST   /im/groups                               imGroupCreate
GET    /im/groups/{groupId}                     imGroup
PATCH  /im/groups/{groupId}                     imGroupUpdate
DELETE /im/groups/{groupId}                     imGroupDelete
GET    /im/groups/{groupId}/members             imGroupMembers
POST   /im/groups/{groupId}/members             imGroupMembersCreate
DELETE /im/groups/{groupId}/members/{memberId}  imGroupMembersDelete
```